After her company renewed its private root certificate authority (CA), a network engineer found that Claude Desktop sessions behind the corporate proxy had started failing with `UNABLE_TO_GET_ISSUER_CERT_LOCALLY`. Both the old root and the renewed one were present, joined by a certificate in which one vouched for the other.

The cause was a change in Claude Desktop v4.16336.0, released 2026-11-03 with Claude Code 2.1.317 bundled. That release made sessions ignore cross-certificates between old and renewed private root CAs in the certificate store. Requests can fail with this error when the CA that issued a proxy's or gateway's certificate names one of those cross-certificates by serial number, in its Authority Key Identifier.

The remedy is to identify the issuing CA for the proxy or gateway and add that issuing CA to the certificate store.